Two requests go out for every caption that a wedding photographer's gallery tool writes. The first is made in the mode that shows HTTP headers, and the second is a normal call to get the caption text. The developer assumed that one call could not deliver both.

One call is enough with the Anthropic Python SDK. The object returned by `client.messages.with_raw_response.create(...)` has a `parse()` method, which yields the `Message` that `client.messages.create()` would have returned.

```python
import anthropic

client = anthropic.Anthropic()
raw = client.messages.with_raw_response.create(
    model="claude-opus-5-6",
    max_tokens=1024,
    messages=[{"role": "user", "content": "Write a caption for a first-dance photo."}],
)
request_id = raw.headers.get("request-id")
message = raw.parse()
caption = next((b.text for b in message.content if b.type == "text"), "")
```

Everything downstream that expects a `Message`, such as the loop over `message.content`, stays unchanged, and the duplicate request is deleted.